**Which read records what for the commerce-agents merchant agent**

Listing provenance comes from `search_listings`, campaign provenance from `get_campaign_performance`, and change provenance from `get_pending_changes`. The full-record read required before editing a listing is recorded by `get_listing`, along with provenance. The values that `present_metrics` resolves are recorded by two tools, `query_metrics` and `get_business_snapshot`. Add `recall_memories`, `get_pricing_context`, `get_order_issues` and `get_inventory_alerts`, which are plain reads, and the count reaches ten. These are the read tools of merchant-mcp-server, the MCP server for the hosted merchant agent in anthropics/commerce-agents.